Four kinds of real developer work formed the test when the code quality company Qodo compared AI models: generating code, creating tests, refactoring and resolving issues. Qodo wanted a model that could match the rigor of human code review at machine speed. By the account in Anthropic's customer story, which does not say which version was evaluated, the model with consistently superior results was Claude, and Qodo chose it. Product Manager Avishay Bikowsky said that on the SWE Bench benchmark too, "we tested multiple models and Claude consistently outperformed."